**Design note: order of work for an eval of a Claude routing flow**

*Context.* Our Claude application routes incoming messages to queues, and we plan to rewrite its prompt. We want an eval, consisting of inputs, a runner and a grader, to show whether the rewrite helps. The product owner will use it to decide on deployment.

*Input source.* We have not yet chosen between hand-written cases and production traffic. Should we choose production traffic, the retention and PII (personally identifiable information) questions get settled ahead of the data pull. Discovering them once the input file sits in the repository is the mistake this ordering prevents.

*First approval.* The product owner reviews the input examples and confirms that they are the cases that matter.

*Second approval.* The product owner reviews the grading method and confirms that it measures the right thing. Both sign-offs are mandatory. An input set and rubric that merely look sensible, generated without this review, would give us an eval that nobody believes.

*Runner.* The script calls the routing function that production calls. We rejected writing a new Claude request inside the eval, because the copy would quietly diverge from the shipped code and we would be scoring the wrong system. On a successful case with a required field missing, the script raises an exception and writes no row.

*Reporting.* Before any score reaches the product owner, we sanity-check the output. Each row must contain every metric, and each value must be plausible. If one is absent or implausible, we stop and investigate instead of presenting the number.